A senior paralegal has watched attorneys rework the same court filing for two weeks and wonders whether AI will ever help with writing that demanding. Thomson Reuters was working on it as of July 8, 2026, when Anthropic's article on the company said it was developing advanced drafting capabilities for complex legal work, including motion drafting. CTO Joel Hron described these as filings that professionals would otherwise "spend days or weeks perfecting." He said the task "always required far too much context and precision" for earlier models. With Claude Fable 5, the article says, it is now within reach. The capability was described as under development at that date. It illustrates one of the four things Hron's team asks of a model: freeing up time for work the team had no bandwidth for before.